"Wouldn't we get an email if someone else had it?" asks a developer at a bike-share company. A teammate has just found a secret from the station-rebalancing agent's server sitting in an old screenshot on a vendor's support ticket.

The secret is `ANTHROPIC_ENVIRONMENT_KEY`, the environment service key for a self-hosted sandbox in Claude Managed Agents (beta). It authorizes polling the environment's work queue and submitting results back to sessions. Waiting for a warning is the wrong plan. Anthropic is able to detect anomalous usage patterns, yet it has no way of knowing that a key was compromised, so noticing the leak is up to the team that hosts the worker.

Suspicion alone is reason to act. The developer revokes the key immediately, generates a replacement, and keeps the new key in a secrets manager instead of an environment file or the sandbox image.